An IT lead at a logistics company keeps a wiki page that tells each new hire which Claude add-ons to set up by hand, and half of them skip it. Organization plugin management in Claude replaces that checklist. A plugin is a package of skills, MCP connectors, commands and agents that gets added to Claude as one unit, and an organization can set a plugin up for its members in three ways: available, installed by default, or required.

The lead could make an optional research plugin available, have a reporting plugin installed by default, and mark the one that every dispatcher needs as required. On Team and Enterprise plans, an Owner also controls which plugin sources members see and whether they can add their own. The steps are in the Claude docs under "Manage plugins for your organization."